A wedding-seating planner shows Claude's brief comment ahead of each guest-list lookup. The interface reads only `text` blocks, and after a model change the comment line goes empty.

On the Claude API, a remark before a tool call is a `text` block or, on some models, a progress update inside a `thinking` block. The interface should check both places.

Reasoning between tool calls always appears in thinking blocks on these models:

- Claude Sonnet 5.6 and Claude Sonnet 5.5
- Claude Opus 5.6, Claude Opus 5.5, Claude Opus 5, Claude Opus 4.8, and Claude Opus 4.7
- Claude Fable 5.2, Claude Fable 5.1, and Claude Fable 5
- Claude Mythos 5.2, Claude Mythos 5.1, Claude Mythos 5, and Claude Mythos Preview

On any of them, the planner finds Claude's between-call reasoning about table conflicts in thinking blocks rather than in text.